`partner_mcp_directory_server_id` is a string field that is always present on the `claude_artifact_partner_send_requested` activity in Anthropic's Compliance API feed (`GET /v1/compliance/activities`), alongside the equally required `claude_artifact_id`. That activity records a member's "Send to" request for Claude to copy an artifact into a partner application. The field holds the tagged ID of the partner's MCP directory listing, meaning the listing's public ID. Its value is as reported by the member's Claude app and is not independently verified.